To record in Python that one of your customers matched Anthropic's zero data retention (ZDR) eligibility list, call the beta update method on their Claude API user profile and supply the beta explicitly, as the CLI also requires:

```python
client.beta.user_profiles.update(
    "uprof_...",
    policy_attestations={
        "efs_edc_20261119": {"type": "list", "eligibility_list_id": "elst_..."}
    },
    betas=["platform-efs-attestation-2026-11-05"],
)
```

Leave out every beta beginning with `user-profiles-`. A raw HTTP request follows the same rule, sending `platform-efs-attestation-2026-11-05` in `anthropic-beta`.